# Design note: what runs unattended in a project chat

This note covers Claude Desktop on third-party (3P) with project chats enabled. A project chat is the conversation where Claude starts threads, which are tasks of the project, and reads their output.

## The automatic turn

Two events make the app start a turn in the project chat by itself: a thread ends, or a reminder that the user set on a thread comes due. The permission mode of the project chat decides whether Claude asks before it starts another thread in that turn. In **Auto**, the safety classifier decides.

## Which mode the chat is in

In version 19.56994.0 or later, project chats, new and existing, start in **Auto** when `autoModeEnabled` is `true` and the model can run Auto mode. A mode that the user picked for the chat takes precedence. The chat starts in **Manual** on older versions, or when the key is `false` or unset.

## Manual does not mean Claude always asks

For **Manual** and **Accept edits**, behavior depends on the version:

- **20.12914.0 or later**: Claude starts threads in the automatic turn and steers existing threads without asking, unless `autoModeEnabled` is set to `false`. Leaving the key unset is not the same as setting it to `false`.
- **20.24353.0 or later**: Claude steers existing threads without asking even where the key is `false`, from the project chat or from another thread.

A report from one thread can therefore set another thread to work with nobody asked.

## What still reaches the user

Every thread asks for approval as its own mode says. A thread begins in the project chat's mode but never in **Skip all approvals**, and the user is the only one who answers its approval prompts.